Two deliberate misconfigurations of a Keycloak realm should fail with two different errors when the realm serves a self-hosted Claude Managed Agents deployment. Putting a claim name that grants don't carry, for example `platform_test`, into the `jwt-claim-enforcer` executor has to produce `invalid_request`. Editing the value of the client's **Custom audience mapping** has to produce `invalid_grant`. The administrator has the test agent call a tool after each edit and finds the error as the `answer` in the session's deployment log.